An RSID, in the docx skill's tracked-change example, is the identifier carried in a text run's `w:rsidR` attribute, as in `<w:r w:rsidR="00AB12CD">`. The skill, an example in Anthropic's article on creating Skills, tells Claude to preserve the original run's RSID for unchanged text by extracting the `<w:r>` element from the original Word document and reusing it. For the new tracked changes, the skill's `unpack.py` script suggests an RSID, which Claude notes and copies for use in its editing script.